**Q: I'm looking at the Daytona demo in Anthropic's claude-quickstarts repo. My guess is that the agent's normal tools work there without changes. Is that right?**

Yes. The demo in `managed-agents/self-hosted-sandboxes/daytona/` of the anthropics/claude-quickstarts repository runs managed-agent sessions in Daytona sandboxes, and those sandboxes are full Linux containers. The default toolset therefore works as it is: `bash`, `read`, `write`, `edit`, `glob` and `grep`.

The layout is one sandbox per session, started by a webhook. It is a self-hosted setup, meaning that the environment is a work queue rather than a sandbox template. A host process that you run claims queued sessions and gives each one its own Daytona sandbox.